**What is ShipHero MCP, and what does it have to do with Claude?**

ShipHero MCP is a plugin listed in the Claude marketplace on claude.com. Its job is to link Claude with your ShipHero account so that you can run ShipHero operations from a Claude conversation. The listing sums it up in one line: "Manage your ShipHero operations from Claude." Once the connection is made, it serves two purposes. You can check what is happening in the warehouse, for example by looking at inventory or unfulfilled orders, and you can take action on it. The actions that change data, such as updating an order, depend on optional write access.